A program that copies Claude Code's `user_agent` value can pass that check in a Claude apps gateway's audit log, so two more signals are worth reading. One is a request arriving from an address the developer doesn't normally use. The other is a request whose ID came from the client, which differs from Claude Code and Claude Desktop traffic, where the gateway itself generates the ID. In the developer's `inference` audit events, the address is in `client_ip`, and the second signal appears as `request_id_from_client` set to `true`.